Students using Mei's tutoring app often press a Stop button halfway through a long explanation. Her first version merely hid the remaining words while the request carried on in the background, and she wants the request itself to end.

With `client.messages.stream()` in the Anthropic Python SDK, there are two ways for a stream to end early. It is cancelled when its context manager exits, and it can be closed sooner by calling `stream.close()`, which aborts the request.

```python
async with client.messages.stream(
    max_tokens=1024,
    messages=[{"role": "user", "content": "Explain long division."}],
    model="claude-sonnet-5-6",
) as stream:
    async for text in stream.text_stream:
        if stop_pressed():
            await stream.close()
            break
        print(text, end="", flush=True)
```

Here `stop_pressed()` is Mei's own check on the button. The synchronous client uses the same call without `await`.